To tell why a Claude Code plugin uninstall stopped, read the text following the colon in `"<plugin>" was not uninstalled:`. When it names a settings file, the plugin may still be enabled through `enabledPlugins` in that file. A second cause is a record that this version of Claude Code is unable to read, and in that case the text after the colon opens with `installed_plugins.json` in place of a settings file name.